Four groups organize the Zoom Electron SDK module reference files in the Zoom plugin for Claude, a partner-built plugin for planning, building and debugging Zoom integrations. The first group is Bootstrap and auth, the second is Core meeting controls, the third is Settings, and the last is Advanced/optional. This grouping comes from the plugin's Electron Meeting SDK module map, the file `module-map.md` in the anthropics/knowledge-work-plugins repository on GitHub.